The flat-score ladder in the lead-triage skill (Anthropic's Small Business plugin) replaces the composite score as the ordering for HubSpot leads when scores are nearly identical. It has six steps:

1. `hs_lead_status`: `NEW` before `IN_PROGRESS` before empty
2. `hs_is_unworked` = `true`
3. `hs_buying_role`: contains `DECISION_MAKER`, then `CHAMPION`, then the rest
4. `jobtitle`: seniority words (VP, Director, Head, Chief, Owner, Manager)
5. `num_associated_deals` ≥ 1
6. `createdate`: newest first